The `user.message` event can be sent to a Claude Managed Agents (beta) session that is pursuing an outcome, which is a described end result paired with a grading rubric. Such a message directs the agent's work while it is in progress. Sending one is optional. With no messages at all, the agent keeps working toward the outcome by itself and iterates until it succeeds or has used up its iterations.